**Q: There's a signature token attached to the thinking part of Claude's response. What is it for, and can I tidy up the reasoning text before I send it back?**

Leave the reasoning text as it is. When extended thinking is enabled in the Claude API, the assistant message starts with a thinking block that holds Claude's reasoning, and that block includes a signature. The signature is a cryptographic token that ensures you haven't modified the thinking text.

It exists for security. The signature prevents developers from tampering with Claude's reasoning process, because altered reasoning could potentially lead the model in unsafe directions. Editing the thinking text, even to tidy it up, is the kind of modification the signature guards against.